**The advisor is switched off in my Claude Code, so this can't be right: our gateway rejects everything with `Input tag 'advisor_20260301'`.**

On v2.1.275 it can be. In a gradual rollout on that version, Claude Code requests carried an advisor tool entry even with the advisor off. The entry is only a declaration and holds no conversation content. The Anthropic API accepts it, and a gateway that forwards request body fields unchanged is unaffected, but a gateway or upstream that validates tool types returns a `400` on every request.

Update to v2.1.276 or later, which doesn't send the entry behind an `ANTHROPIC_BASE_URL` gateway unless you turn the advisor on. To remove the entry while staying on v2.1.275, set:

```bash
export CLAUDE_CODE_DISABLE_ADVISOR_TOOL=1
```